**Q: I pre-approve my in-process MCP server with `allowedTools: ["mcp__records__*"]` in the TypeScript Agent SDK. Doesn't that wildcard mean `delete_record` can never prompt?**

It can still prompt. Mark the tool `permission_policy: "always_ask"` in the server config's policy list, and calls reach your `canUseTool` callback as `mcp__records__delete_record` despite the wildcard:

```typescript
records: {
  ...records,
  tools: [{ name: "delete_record", permission_policy: "always_ask" as const }]
}
```

This needs Agent SDK v0.3.301 or later and Claude Code v2.1.301 or later. In `auto` mode the classifier could approve the call first, so pass `{ annotations: { destructiveHint: true } }` to `tool()` and the call still reaches the callback. Other exceptions remain: a mod in a loaded plugin can approve the call, `dontAsk` mode denies it unless a mod approved it, and `plan` or `bypassPermissions` mode can approve it earlier.